A museum educator named Theo asks Claude for a moving piece that brings together visitor numbers, a few exhibit photos and some captions. The result plays like a brief clip, and he is curious what he has actually received, since he expected an ordinary video file.

Theo used Claude Motion, a beta feature on Team and Enterprise plans. What it produces is an artifact, an item Claude creates and saves in the **Artifacts** tab, and this one is made from the Motion template. Working from his prompt, Claude wrote the animation as code, and that code sets the text, charts, shapes and images in motion. Playback feels like watching a short video.

If Theo needs a video file for the lobby screen, he can click "Export" and choose MP4.